**Planning the call: briefing an account manager on an organization switch**

*To: account manager. Subject: moving your customer's billing to their other Claude organization*

Our app bills this customer through Linked billing, a feature of Claude Platform OAuth. It's a Beta Service that can change and might not be suitable for production use. Please cover four points when you schedule the switch.

**Who has to attend.** We need a person with the Admin or Billing role in the organization they're moving *to*. We don't start until that person is ready to approve.

**Why timing matters.** While the current link is active, the approval page offers only the organization that's already linked, so we unlink first. From that unlink until our back end exchanges the code from the new approval, requests that bill this customer are refused.

**What to ask beforehand.** Ask whether they have already unlinked our app themselves. They can do that at any time on their Linked platforms page, and Anthropic doesn't tell us. We find out only after a refused request, a check before billing, or a scheduled check. If they did unlink, we skip our own unlink step.

**What changes for them.** The spend cap that the first organization had for our app doesn't carry over, so mention that explicitly.

On our side, we send the approver through approval with the same user profile and the same scope. We then overwrite the stored `connection_id` with the new one and save the new OAuth tokens if we use them. The profile reads **Linked** again, this time through the other organization.